**`cmek_context_unavailable` (HTTP 503)**

`cmek_context_unavailable` is the error code that the Claude API's Create Skill endpoint (`POST /v1/skills`) pairs with HTTP status 503. Found in `error.details.error_code` of the response body, it says that the encryption settings of the workspace could not be read and that the request was refused for that reason. The advised response is to retry in a few minutes.